**A fund is flagged and I want to know why. Which BlackRock Advisor Center skill handles that in Claude?**

Use `portfolio-observations-and-opportunities`, one of the seven skills in the BlackRock Advisor Center plugin in the Claude marketplace. Explaining why a fund is flagged is among the requests it is meant for, and so is a request to show opportunities. The listing describes four things the skill reviews: returned portfolio opportunity checks, fund-health details, Funds to Explore, and approved follow-up links. Like the plugin's other skills, it is a BlackRock Advisor Center 360° skill that works through Advisor Center MCP tools.